Whether a faster setup for a Claude workload is kept depends on a number and a test, both recorded before comparisons begin. The test might require the lower end of the interval over the eval's tasks to reach that number or exceed it. This threshold has no say over which changes get tested, and it applies only to the choice of what stays. In a measured latency search, which weighs many changes on an eval, the threshold is called the quality bar and forms the second decision rule.